**Who owns the AI Fluency pK-12 trainer materials, and what license are they under? I thought they were Anthropic's alone.**

The copyright is shared. The kit in Claude Academy's "AI Fluency for pK-12: Train the Trainer" course is copyright 2026 Anthropic and the American Federation of Teachers, so both organizations are named as holders. It is released under the CC BY-NC-SA 4.0 license. If you need a line for your records or a credits slide, note the year 2026, both copyright holders, and the license name CC BY-NC-SA 4.0. The kit consists of a workshop deck, a facilitator guide and a learner workbook for pK-12 educators.